# How to validate a plugin marketplace `.zip` with curl

The Validate Plugin Marketplace Archive endpoint of Anthropic's Plugins API checks whether a zipped plugin marketplace directory would synchronize into claude.ai, without connecting or storing it. The Plugins API is available to Claude Enterprise organizations only. Claude Platform (Claude Console) organizations and organizations with HIPAA readiness enabled cannot use it.

**1. Get the right key.** Put an Admin API key with the `read:plugins` or `write:plugins` scope in `ANTHROPIC_API_KEY`. The scopes `read:org_audit` and `read:compliance_org_data` do not grant access.

**2. Zip the marketplace directory.** The archive must be DEFLATE- or STORE-compressed and at most 32 MB.

**3. Send it.**

```bash
curl https://api.anthropic.com/v1/organizations/plugin_marketplaces/validate_archive \
    -H 'Content-Type: multipart/form-data' \
    -H 'anthropic-version: 2026-10-21' \
    -H "Authorization: Bearer $ANTHROPIC_API_KEY" \
    -F 'archive=@/path/to/archive'
```

The body is `multipart/form-data`, and the `-F` option places the file in a form field named `archive`. The key travels as a bearer token in the `Authorization` header. This call sends no `anthropic-beta` header: `anthropic-beta: ce-plugins-2026-09-01` is accepted but not required, and a request that leaves it out must send `anthropic-version`, here `2026-10-21`.

**4. Read the report.** A 200 response is a JSON object with nine top-level fields: `commit_sha`, `manifest_error`, `manifest_error_code`, `plugin_errors`, `plugin_warnings`, `ref`, `total_plugin_count`, `type` and `valid`. The `type` field is always `"plugin_marketplace_validation_report"`. The report is not a stored object and nothing in it can be retrieved afterwards, so save the output if you need it later.